Scenario C in the English language arts reference of Anthropic's `k12-lesson-differentiation` skill covers the case where no lesson is present to adapt. Claude is told to ask before proceeding, with this wording: "Happy to differentiate. Do you have a specific lesson in mind? You can paste it, share a file, or tell me the grade + strand (reading, writing, or both) + standard and I'll work from that."